Fun passion projects are the best way to learn, they can often lead to innovation, and many of them can turn into successful businesses. This is the belief that CEO Peter Szalontay attributed to his company, Lazy AI, in an Anthropic customer case study. Lazy AI uses Claude so that users can build web applications through conversational prompts.